The state Medicaid policy checklist (`state-policy/STATES.md`) of the fraud-detection skill in Anthropic's anthropics/healthcare repository is a table with five columns: a completion checkbox, the state, the discovered index URL, a count headed "PDFs", and notes. The notes describe how each state publishes its policy, for instance whether the command-line download tool curl works or a browser is needed. In the rows from NY through MN, the PDFs column shows about 60 for New York, 1 for Michigan, and between 13 and 18 for every other state.